**Q: I expected the `dispatch_analysts` tool in the Research Desk workshop to sit in `src/lib/orchestrator.ts` next to the dispatch handler. Isn't it there?**

It is in a different file. The solutions for the Research Desk workshop (Anthropic's anthropics/cwc-workshops repository) place the `dispatch_analysts` tool in `src/lib/provision.ts`, together with the analyst coordinator. That file covers TODOs 3 and 4 of the numbered `TODO(workshop-N)` stubs that the workshop leaves for participants to complete. The dispatch handler is where you expected, in `src/lib/orchestrator.ts`, the file for TODOs 1 and 7. In this app, the head of research agent dispatches one filing analyst per ticker through a custom tool that the app's own server fulfils. The completed `src/lib/provision.ts` is in the `research-desk/solutions` folder at that same path.